A museum is rebuilding its collection database over two weeks. The agent that writes object captions each night should stay quiet meanwhile, but the developer wants to try it by hand against the new data, and tonight's job is already halfway through.

Pausing fits all three needs. The nightly job is a scheduled deployment in Claude Managed Agents (beta header `managed-agents-2026-04-01`, set automatically by the SDK), meaning an agent that starts a session on a cron schedule. In Python:

```python
client.beta.deployments.pause(deployment.id)

# Still allowed while paused
client.beta.deployments.run(deployment.id)
```

The pause call suppresses scheduled triggers from that point forward and sets `paused_reason: {"type": "manual"}` on the deployment. It does not stop sessions that are already running, so tonight's captions finish. Manual runs, which create a session immediately, remain permitted during the pause, and the developer can test whenever the new database is ready.